**Code review: bash script that creates a federation issuer**

The script calls the Claude API's beta Create Federation Issuer endpoint to register an OIDC provider for workload identity federation. `TOKEN` holds an OAuth access token with the `org:admin` scope, which is correct, since Admin API keys are not accepted.

```bash
status=$(curl -s -o out.json -w '%{http_code}' \
    https://api.anthropic.com/v1/organizations/federation_issuers \
    -H 'Content-Type: application/json' \
    -H 'anthropic-version: 2026-10-21' \
    -H "Authorization: Bearer $TOKEN" \
    -d '{"issuer_url": "https://token.actions.githubusercontent.com", "name": "github-actions"}')

if [ "$status" = "200" ]; then
  jq -r '.id' out.json
else
  echo "failed: $status"
fi
```

**Comment 1, failure branch.** Printing only the status discards the most specific information. This endpoint puts its own codes in `error.details.error_code`, so print that too:

```bash
jq -r '.error.details.error_code' out.json
```

The value to expect there is `sandbox_egress_restricted`, which is paired with status 403. Keep the status in the message as well, because any method can also return the general HTTP errors.

**Comment 2, success branch.** Saving `id` is right; the value starts with `fdis_`. The 200 body offers more than that, though. Besides `id`, it has `type`, `name`, `issuer_url`, `jwks`, `check_jti`, `max_jwt_lifetime_seconds`, `poll_status`, `jwks_polling_disabled_at`, `created_at`, `created_by_actor_id`, `updated_at`, `updated_by_actor_id`, `archived_at` and `archived_by_actor_id`. Logging a few of them shows which settings the new issuer ended up with:

```bash
jq '{id, name, issuer_url, jwks, check_jti, max_jwt_lifetime_seconds}' out.json
```

**Comment 3, reruns.** A second run sends a duplicate `name` and gets 409. Decide whether the script should treat that as a failure.